Port 7844, over both TCP and UDP, toward `198.41.192.0/19` and `2606:4700:a0::/44` is how Cloudflare's cloudflared agent connects to the Cloudflare edge, and the authoritative list of those IPs is in Cloudflare's tunnel firewall documentation. Port 443 toward `api.anthropic.com` is used once, for tunnel provisioning at setup. A third path runs from Anthropic's MCP Gateway component to the organization's own MCP servers. These are the outbound requirements of MCP Tunnels, in private beta. On a Helm deployment, turning on the chart's `networkPolicy` value enforces the restriction.